`injection_location` on a Claude Managed Agents `environment_variable` vault credential must leave at least one location enabled for secret substitution. A create or update that would disable both `header` and `body` returns 400. An explicit `null`, for the object or for either field, also returns 400 and should be omitted instead. The response always includes both fields with their resolved values. This value is rejected:

```json
"injection_location": { "header": false, "body": false }
```